Mindset shift first, cost-per-task tuning later: that ordering sums up a contrarian stance on the return on investment from AI. Its proponent warns that those who "optimize too much for the rate of return calculation" will "miss the forest for the trees," though he continues to follow DevOps Research and Assessment (DORA) measures and the time from idea to production. Anthropic's July 8, 2026 article attributes the view to Thomson Reuters CTO Joel Hron.